PanOS MCP has a CLI mode, and its Claude marketplace listing directs users to that mode for multi-firewall setups. The listing points to the GitHub repository at github.com/apius-tech/Palo-MCP for it. PanOS MCP itself is a plugin for controlling Palo Alto Networks PA-Series firewalls and Panorama with AI.